A support technician is handed a log full of identifiers from calls that changed Claude workspaces. The field names were stripped out, and he cannot tell which string refers to what.

The prefixes help. In the example response of the Claude API's Update Workspace endpoint (`POST /v1/organizations/workspaces/{workspace_id}`), the returned object has `type` set to `"workspace"`, and three of its IDs start with a recognizable prefix:

```json
{
  "id": "wrkspc_01AbCdEfGhJkLmNpQrStUvWx",
  "external_key_id": "ekey_01SDCCSbTxrXDpWc1phhtcfK",
  "type": "workspace",
  "user_profile_id": "uprof_01SDCCSbTxrXDpWc1phhtcfK"
}
```

Here `wrkspc_` marks the Workspace's own `id`, `ekey_` marks the `external_key_id` of a customer-managed encryption key (CMEK) configuration, and `uprof_` marks the `user_profile_id` of an attached user profile. One exception matters for sorting: on Claude Platform on AWS, the `external_key_id` value for an AWS KMS key is the key's ARN.